**Timeline: one week in the life of a 7-day Developer API key on Claude Platform**

A Developer API key is a secret, created in the Claude Console, that accompanies each request to Claude. This timeline follows a key that Aiko uses while prototyping.

**Monday, creation.** On the API keys page (`platform.claude.com/keys/api-keys`), Aiko has to pick an expiration. The full menu is four presets (3 hours, 1 day, 7 days, 30 days), a custom date and time, and **Never**. Her organization has a maximum expiration policy, so her menu is shorter: **Never** is absent, and neither a preset nor a custom date can exceed the policy's maximum. She selects 7 days, which the policy allows.

**Wednesday, second thoughts.** The prototype will clearly take longer than a week. Aiko looks for a way to push the date back and finds none. Expiration is fixed at creation and can't be moved later or earlier.

**During the week, visibility.** The API keys table in the Console displays when the key expires. An admin's reporting script gets the same information from the Admin API, where both List API Keys and Retrieve API Key include `expires_at` for each key. That value exists so that keys can be rotated ahead of time.

**Before the deadline, a warning.** Anthropic emails Aiko as the key's creator. The email goes out because the key lasts at least 3 days, a threshold that the 3-hour and 1-day presets don't reach.

**The following Monday, expiry.** Any request that still sends the old key fails with a 401 `authentication_error`. The key can't be switched back on, and deleting it is the only action left. Aiko regains access by creating a new key and putting it where the old one was.